**My understanding is that Brand Voice treats voice as fixed and tone as adjustable. Have I got that right?**

That matches how the `/brand-voice:enforce-voice` command works in Tribe AI's Brand Voice plugin for Claude Cowork. Its second enforcement step tells Claude to apply voice constants and to flex tone for context. The voice constants are expressed as "We Are / We Are Not" statements, which set out what the brand is and what it is not. Tone is the part that moves with the situation, and the command names three dimensions along which it flexes: formality, energy and technical depth. Two pieces for different audiences can therefore differ in tone while sharing the same voice constants.